**Decision guide: does Claude's chat-moving beta describe your case?**

Claude's Projects feature gained a beta that lets people move chats into projects. Anthropic announced it in the Claude changelog on Dec 14, 2026, under the title "Move chats into projects". Four questions show whether a given situation matches what was announced.

1. **Which account type is involved?** The changelog lists this beta for the Individual account type.
2. **Which plan is the account on?** Anthropic named three plans for the beta: Pro, Max, and Ultra.
3. **Whose chat is being moved?** The announcement covers a user's own chats.
4. **Where is the chat going?** The destination Anthropic described is the user's private projects.

Consider a person with an Individual account on the Max plan who has a chat of their own and wants it in one of their private projects. Each answer matches the announcement, so this is the case that the beta describes. The same holds if that person is on Pro or Ultra instead of Max.

In every matching case, the capability was announced as a beta. The changelog files it under the product Claude and the feature Projects.